**I'm nervous about my script clobbering notes the agent changed after I last read them. Can an update bail out if the text isn't what I saw?**

Yes. In Claude Managed Agents (beta), UpdateMemory takes an optional `precondition` that holds the SHA-256 hash of the content you expect the memory to have. A memory is one text document in a memory store, addressed by its `mem_...` ID.

```
POST /v1/memory_stores/{memory_store_id}/memories/{memory_id}

{
  "content": "<new text>",
  "precondition": {"type": "content_sha256", "content_sha256": "<expected hash>"}
}
```

If the hash doesn't match, the request fails with `409` and `memory_precondition_failed_error`. Your script can then read the memory again, reapply its change to the current text and retry with the new hash. The check is opt-in, so include the object on every update that needs this protection.